Two engineers at a weather-forecasting startup disagree in code review. One assumes that any reply sent afterwards for a slow modelling job must close it, and the other says that timing and closing are different questions.

For async tools on the Claude Messages API, the second engineer is right. Each `tool_result` block is classified in two ways:

- **Timing.** The first result is in the `user` message right after the call. A late result is any later one for the same call.
- **Effect.** A running result has `status: "running"` and leaves the call open. A final result is any other block, and it ends the call.

| | Running | Final |
| --- | --- | --- |
| First | Makes the call async | Ends the call right away |
| Late | Progress update | Ends the async call |

Running results and late results need Claude Opus 4.8 or a newer model, and only calls to custom tools can be async.